**Why a prompt breaks on unexpected inputs**

A Claude prompt that fails in production as soon as users send inputs nobody anticipated may have been checked too lightly before release. The risk of this kind of breakage is significant when the developer ran the prompt one time, liked the result and called it finished. That habit is the test-once approach, and a single passing run offers little protection against unexpected user input.